Every time a frustrated client writes in, an account manager at a payments startup opens two tabs: one to see what the client reported before, another to look up the account and whom to contact. She would like her drafting assistant to have both kinds of information.

Anthropic's Customer Support plugin, from the knowledge-work-plugins repository, covers these with two separate additions in Claude settings. Adding a support platform, which is the team's ticketing system, provides ticket history and customer context. Adding a CRM provides account details and contact information. Among the plugin's included MCP connections, Intercom is the support platform and HubSpot is the CRM. For the reply itself she can use `/draft-response`, the command that drafts a customer-facing response for any situation.